`/legal-clinic:cold-start-interview` is a skill in Anthropic's legal-clinic plugin, kept in the GitHub repository anthropics/claude-for-legal. Its opening tells the supervising professor that it is a one-time clinic setup lasting ten to fifteen minutes. The questions cover practice areas, jurisdiction and how the professor supervises, and then the skill asks for the clinic handbook plus any filing guides or local court rules given to students. What it learns feeds `/ramp`, the onboarding students run at the start of each semester, and every other command in the plugin.

```
/legal-clinic:cold-start-interview
```